# Design note: client-side types for a Claude API spend limit increase request

This note proposes how an application can model the `SpendLimitIncreaseRequest` object returned by the Claude API's Get Spend Limit Increase Request endpoint. The layout is drawn from the endpoint's example 200 response, so it records what that example shows and is not a complete schema.

**Outer record.** It needs `id`, `actor`, `created_at`, `period`, `resolution`, `resolved_at`, `resolved_by`, `spend_summary`, `status` and `type`. The example's `type` value is `"spend_limit_increase_request"`.

**One reusable actor type.** The example's `actor` and `resolved_by` have identical fields: `type` (`"user_actor"`), `deleted` (a boolean), `email_address`, `name` and `user_id`, with an ID such as `"user_01WxYzAbCdEfGhJkMnPqRsTu"`. A single client type covers both.

**A separate summary record.** The nested `spend_summary` has nine fields in the example: `actor`, `amount`, `auto_raise`, `currency`, `period`, `period_to_date_spend`, `scope`, `source` and `spend_limit_id`. The names `actor` and `period` occur both here and in the outer record, so flattening the two levels into one table would cause name collisions.

**A smaller user reference.** Within the summary, `scope` and `source` are not actor objects. Each carries only two fields, and the `type` string is `"user"`, not `"user_actor"`:

```json
{
  "type": "user",
  "user_id": "user_01WxYzAbCdEfGhJkMnPqRsTu"
}
```

**An auto-raise record.** The summary's `auto_raise` object groups a timestamp, `expires_at`, with a `spend_limit_increase_request_id` and a nested `reverts_to` object, shown as `{"amount": "50000", "type": "amount"}`. That nested value warrants its own two-field type.